`[]anthropic.ContentBlockParamUnion` is the slice type in which a manual tool-use loop in the Claude Go SDK gathers the results of one assistant turn. Each executed tool call adds one `tool_result` block to it. When all calls are done, the slice is expanded into the variadic `anthropic.NewUserMessage`, so the full set of results travels in a single user message.

```go
toolResults := []anthropic.ContentBlockParamUnion{}
// append one tool_result block per tool call
messages = append(messages, anthropic.NewUserMessage(toolResults...))
```